**Installing `@modelcontextprotocol/ext-apps`**

`@modelcontextprotocol/ext-apps` is the npm package of the MCP Apps SDK, used to add interactive UI to an MCP server for Claude. Install its `1.x` line, which pairs with the `1.x` MCP SDK (`@modelcontextprotocol/sdk`):

```bash
npm install @modelcontextprotocol/ext-apps@^1
```

Running `npm ls --depth=0` afterward confirms that the package is present. Claude's MCP Apps quickstart was verified with version 1.7.5, and its project then lists three packages:

```text
mcp-quickstart@1.0.0 /path/to/mcp-quickstart
+-- @modelcontextprotocol/ext-apps@1.7.5
+-- @modelcontextprotocol/sdk@1.30.1
`-- zod@4.6.5
```